Assigning an external key to a workspace changes how a Claude Console organization's data is protected, which makes it an Admin API sensitive action to be sent with an access token that has the `org:admin` scope. The assignment happens when `external_key_id` is included in a request to either of the first two paths below. Creating or changing the key itself, through the last two paths, is classified the same way.

```
POST /v1/organizations/workspaces
POST /v1/organizations/workspaces/{workspace_id}
POST /v1/organizations/external_keys
POST /v1/organizations/external_keys/{external_key_id}
```